The owner of a brewery inventory tool prefers not to switch on beta features, yet his Claude Fable 5.1 coding agent keeps reading files one per turn, which slows each session.

The usual home for the batching nudge is a turn-scoped system message, which needs the beta header `mid-conversation-system-clear-at-2026-08-21`. A route without that header exists too. When sending tool results back, put the sentence into the same user message as a text block, and position that block after the `tool_result` blocks:

```text
First privately list what you need next; then request every item that doesn't depend on another's result in this one response.
```

If the model asked for two files, the user message then holds two `tool_result` blocks followed by one text block with the nudge. No `role: "system"` entry and no `clear_at` field are involved in this version.